Writing typed structs for an internal admin tool, a backend developer declared every Workspace setting as a flat string, and his parser broke on the reply to his first update call. Two fields in the response of the Claude API's beta Update Workspace endpoint (`POST /v1/organizations/workspaces/{workspace_id}`) are nested objects.

In the example response, `data_residency` holds `allowed_inference_geos`, `default_inference_geo` and `workspace_geo`. The field `inference_data_privacy` holds `human_review`, `safeguards_storage` and `transcripts_storage`, and each of those three is itself an object with a `type` field:

```json
{
  "data_residency": {
    "allowed_inference_geos": "unrestricted",
    "default_inference_geo": "global",
    "workspace_geo": "us"
  },
  "inference_data_privacy": {
    "human_review": {"type": "disabled"},
    "safeguards_storage": {"type": "internal"},
    "transcripts_storage": {"type": "internal"}
  }
}
```

His structs need one level of nesting for the geo values and two levels for the `type` values under `inference_data_privacy`.